To stop every Inference hooks check in a Claude Enterprise organization without losing the configuration, one switch is enough. With it off, the AI security server receives nothing, no matter how **Check prompts and tool calls**, **Validate tool calls**, **Check files** or **Send file content** are set. Expect roughly a minute before all Anthropic servers have the change, the same delay that edits to those switches and values have. A request in flight at that moment completes under the earlier setting. That switch is **Enforce verdicts**.